**Q: We've got all these separate Claude Code counters now, but each one alone doesn't say much. How do I put them together into something useful?**

The Claude Code ROI guide in the anthropics/claude-code-monitoring-guide repository recommends four approaches. Pair session count with pull request (PR) count to measure conversion from Claude sessions to completed work. Compare token usage patterns with commit frequency to see whether high token usage correlates with code quality. Follow code edit tool decisions to track developer confidence in Claude's suggestions. Calculate cost per PR by dividing total costs by PR count over a time period. The guide's key insight is that Claude Code's built-in metrics work best when combined with your existing Git and project management data.